The status code that your server returns decides what happens to a Claude Managed Agents (beta) webhook delivery. Anything in the `2xx` range acknowledges it. A `3xx` gets the endpoint disabled at once, because Anthropic never follows redirects, and other failures lead to retries and also count against the endpoint. To process the event, parse it, branch on `data.type`, and load the resource whose ID is in `data.id`. With the Python SDK, an idle session is loaded like this, given a parsed `event`:

```python
if event.data.type == "session.status_idled":
    session = client.beta.sessions.retrieve(event.data.id)
return "", 200
```